Which errors deserve a second try? A ferry-ticketing assistant built on Claude currently resends on all of them, so API errors and cut-off bookings loop alongside genuine glitches.

For a streaming beta tool runner in the TypeScript SDK, the `catch` block rethrows three things: any `Anthropic.APIError`, an error class the app defines for unsafe turns such as truncated tool input, and any failure once the retry counter reaches 2.

```typescript
class TruncatedToolInput extends Error {}

for (let attempt = 0; ; attempt++) {
  try {
    for await (const messageStream of runner) {
      await messageStream.finalMessage();
      attempt = 0;
      // check stop_reason; throw TruncatedToolInput for cut-off input
    }
    break;
  } catch (err) {
    if (err instanceof Anthropic.APIError || err instanceof TruncatedToolInput || attempt >= 2) {
      throw err;
    }
    runner = client.beta.messages.toolRunner({ ...runner.params });
  }
}
```

Two failures pass that test and get retried: tool-input JSON that cannot be parsed, and a connection lost mid-stream. Neither one is an `Anthropic.APIError`.